Retiring a Claude Managed Agents session can mean freezing it or removing it, and neither choice can be undone. Freezing leaves the session read-only with no way to unarchive it, and the beta SDK call for that is `client.beta.sessions.archive(sessionId)`. Removal erases the session for good, which is what `client.beta.sessions.delete(sessionId)` does. In both calls, `sessionId` identifies the session being retired.